**Claude Code 2.0.0 and the releases that followed it**

Claude Code is Anthropic's agentic coding tool, used in the terminal or an IDE through natural language commands. Version 2.0.0 changed both its appearance and its command set. It shipped a new native VS Code extension, and the changelog describes the visual refresh as a "Fresh coat of paint throughout the whole app". Two slash commands arrived: `/rewind`, which rewinds a conversation to undo code changes, and `/usage`, which shows plan limits. Pressing Tab began to toggle thinking, and that choice was sticky across sessions.

Developers building on the tool saw changes too. The Claude Code SDK became the Claude Agent SDK, the `--agents` flag made it possible to add subagents dynamically, and the `claude config` command was "unshipped", meaning removed.

Configuration cleanup continued in 2.0.8. That release dropped four deprecated options from `.claude.json`: `allowedTools`, `ignorePatterns`, `env` and `todoFeatureEnabled`. Users were told to configure these in `settings.json` instead. On the IDE side, 2.0.8 let people drag and drop files and folders into the chat.

Version 2.0.10 returned to the terminal. Its renderer was rewritten, which the release notes say was for a "buttery smooth UI". Shell commands in bash mode gained tab completion, and Ctrl-G opened the prompt in the system's configured text editor. MCP servers could be enabled or disabled by @mentioning them or from `/mcp`. PreToolUse hooks also gained the ability to modify tool inputs.